**Sending raw bytes with the Anthropic Python SDK**

A raw, non-JSON payload sent through the low-level `client.get/post/put/patch/delete` methods of version 1 of the Anthropic Python SDK goes in the `content=` argument. For a streaming upload, `content=` can be given an iterator. Putting bytes in `body=` was a deprecated habit of `0.x` that produced a warning; in v1 `body=` is JSON-serialised without exception. The response class in the example comes from `httpx2`, the HTTP library v1 is built on.

```python
client.post("/v1/example", content=b"raw payload", cast_to=httpx2.Response)
```